A new contributor to the Model Context Protocol (MCP) repository searches for the code behind the rules on replacing a project leader and finds none. He wants to know what putting those rules into effect was supposed to involve.

SEP-2085, the Final-status Process proposal created 2025-12-05, defined its implementation as an edit to the governance text. Upon acceptance, two sections, Succession and Amendment, were to be added to `docs/community/governance.mdx`, inserted after the "Lead Maintainers (BDFL)" section and before the "Decision Process" section. The planned layout of that part of the file:

```text
Lead Maintainers (BDFL)
Succession        (new)
Amendment         (new)
Decision Process
```

He should look between those two existing headings. SEP-2085 is kept as a historical record of the design as accepted, so it does not reflect changes made after finalization.